Printing Claude's reply in Go means finding a text block among the response's content blocks. Assume `client` is an Anthropic Go SDK client built with a SPIFFE token provider for Workload Identity Federation. Send the message, then test each block's type:

```go
message, err := client.Messages.New(ctx, anthropic.MessageNewParams{
	Model:     anthropic.ModelClaudeOpus5_6,
	MaxTokens: 1024,
	Messages:  []anthropic.MessageParam{anthropic.NewUserMessage(anthropic.NewTextBlock("Hello, Claude"))},
})
if err != nil {
	panic(err)
}
for _, block := range message.Content {
	if textBlock, ok := block.AsAny().(anthropic.TextBlock); ok {
		fmt.Println(textBlock.Text)
		break
	}
}
```

The type assertion that exposes `textBlock.Text` is `block.AsAny().(anthropic.TextBlock)`.